**Adding a block after a connector was already denied**

Suppose a Claude Enterprise administrator denied members' requests for a directory connector without blocking it, and now wants members to stop asking for it. While the Connector Request's status is `denied`, sending the denial again with `block` set to `true` is accepted as a retry and sets the Connector Request Block, provided none exists yet. The call is Deny Connector Request, `POST /v1/organizations/connector_requests/{directory_connector_id}/deny`, from the Claude API's beta Connectors API. It needs `anthropic-beta: ce-connectors-2026-09-16` and is unavailable to Claude Platform (Claude Console) organizations and organizations with HIPAA readiness enabled.